An inherited Go repository for a campground reservation assistant contains this line in several services, each of which calls a different Claude model:

```go
Thinking: anthropic.ThinkingConfigParamOfEnabled(4096),
```

The new maintainer needs to sort out where it is safe. The helper turns on budget-based thinking, which gives Claude a set number of tokens to reason with, and its status in the Anthropic Go SDK depends on the model:

- On older models it is the method to use, with a budget of at least 1024 and below `MaxTokens`.
- On Opus 4.6 and Sonnet 4.6 it is deprecated.
- On Fable / Mythos 5/5.1/5.2, Opus 4.7+ and Sonnet 5+ it is removed, and sending it returns a 400.

Services in the last two groups move to adaptive thinking, written as `anthropic.ThinkingConfigParamUnion{OfAdaptive: &adaptive}` with `adaptive` an `anthropic.ThinkingConfigAdaptiveParam`.